**Q: A teammate says I can put a `$schema` key in my Claude Code plugin files and the validator will accept it. Is that true?**

A: Your teammate is right, as of Claude Code 2.1.120. In that release, `claude plugin validate` began accepting `$schema` in `plugin.json`. For `marketplace.json` the change was wider: the command accepts three keys at the top level of that file, namely `$schema`, `version`, and `description`. Keep the two files distinct when reading that change. All three top-level keys were added for `marketplace.json`, while `$schema` is the one key that 2.1.120 added for `plugin.json`.